Defining a data class for Security posture results from the Compliance API on Claude Platform is simple in one respect: no field is optional, because none is ever left out and an empty one arrives as `null`. The outer class has five members. A constant marker, `security_posture`, goes in `type`. The organization's UUID goes in `organization_id`. The RFC 3339 UTC moment when all controls were evaluated is `evaluated_at`. Whether attestation comments were read is `comments_status`, and the list of results is `controls`.